The daily renewal of a Docker Compose install, if one exists, comes off the host's schedule during the step that stops a Claude Enterprise MCP tunnel stack. A second host task follows in the final step, after the tunnel is archived, when the stored credentials are deleted:

```bash
sudo rm -r /path/to/mcp-tunnel/data
```

Giving the full path of `data/` protects other directories that have the same name.